**Quick Start Path of the Zoom plugin's video-sdk/web skill**

The Quick Start Path is a five-step order that the Zoom plugin's video-sdk/web skill (anthropics/knowledge-work-plugins) recommends to newcomers to the Zoom Video SDK for Web:

1. Read the architecture pattern in `concepts/sdk-architecture-pattern.md`.
2. Implement session join, using the working JWT and join code in `examples/session-join-pattern.md`.
3. Listen to events with `examples/event-handling.md`.
4. Implement video with `examples/video-rendering.md`.
5. Troubleshoot with the diagnostic checklist and error code tables in `troubleshooting/common-issues.md`.

The JWT is the server-generated signature passed when joining a session.